**Searching only the named folder in a large repository**

In a big repository, file searches go faster when they cover less ground. Claude Code 2.1.336 (December 3, 2026) applied that to patterns with a folder in them: given something like `src/**/*.ts`, the search looked inside `src` and nowhere else. The condition is that the pattern itself names a folder. This speed improvement was made to Claude Code's Glob tool, which matches files against patterns.